Real-world repositories can be large and messy, running to hundreds of thousands of lines, and Claude Code has to stay effective in them. Teams in that position need ways to manage context windows across that much code, to structure CLAUDE.md when the repository is a monorepo, and to hold Claude's focus on the current task. Anthropic teaches these strategies in "Claude Code Advanced Patterns: Subagents, MCP, and Scaling to Real Codebases," an on-demand webinar.